**Q: So under Claude's differentiation skill I can print "have a partner read this to you" on the worksheet, and that takes care of my students with decoding gaps?**

Neither part holds. Anthropic's `k12-lesson-differentiation` skill does accept read-aloud or partner-reading permission as a scaffold for below-level ELA students, but the permission is teacher-side and is not embedded in the worksheet. Its role is also limited. The skill's ELA reference describes it as an access bridge, a way into the grade-level text, for students with decoding gaps who are receiving phonics intervention separately. It is not a substitute for that intervention.